**Q: A coworker said setting `CLAUDE_CODE_AUTO_MODE_SERVER=0` stops auto mode's approval prompts behind a gateway. True?**

It's not. In Claude Code, the `0` doesn't stop the approval prompts or denials. It's one of two variables that can turn off the server's auto mode checks, and missing server checks are part of why those prompts appear. The other variable is `CLAUDE_CODE_DISABLE_EXPERIMENTAL_BETAS=1`.

Before February 16, 2027, setting `CLAUDE_CODE_DISABLE_EXPERIMENTAL_BETAS=1` while leaving `CLAUDE_CODE_AUTO_MODE_SERVER` unset turns the server's checks off, apart from exceptions covered under disabling pre-release capabilities.

On v2.1.337 or later, have the gateway pass the checks through, remove the `0`, remove the betas variable if the gateway doesn't need it, and restart Claude Code.